Priyanka maintains an open-source library and already has a Claude Code job in the cloud that triages her repository on a timer. When something happens on GitHub between timed runs, she starts the job by hand. She would like the GitHub activity to start it for her.

Her job is a cloud scheduled task, a scheduled or triggered Claude Code run hosted in the cloud, and the `RemoteTrigger` tool manages it. The action she needs is `create_webhook_trigger`. It attaches an event source, such as a GitHub event, to a scheduled task that already exists, so that the event fires the task. The call requires a `body`, which names three things: the source, the events and the task to fire.

This action needs Claude Code v2.1.225 or later. `RemoteTrigger` itself requires a session authenticated with a claude.ai account on a plan with cloud scheduled tasks enabled.